**Q: After years of litigating, I value consistency across filings. So when the claude-for-legal skill drafts my rebuttal, it should just reuse the best sentences from my opening, shouldn't it?**

It shouldn't. The brief-section-drafter skill in Anthropic's claude-for-legal repository agrees that consistency is good, but it separates echoing from repeating. Echoing means using the same key terms, the same framing of the central issue and the same characterization of the other side's theory. That reinforces your theory of the case and makes the record coherent. The skill tells Claude to avoid lifting whole sentences, reusing distinctive phrasings so often that the tribunal notices, and repeating an argument verbatim without advancing it. It warns that "A rebuttal that sounds like a re-read of the opening loses ground."